A database migration helper built on Claude Opus 5.6 is meant to display SQL in a side panel as it is written. Sometimes the panel stays blank and then fills in one jump, although the developer asked for early delivery of the tool's input.

The tool definition carries two flags:

```json
"eager_input_streaming": true,
"strict": true
```

In the Claude API, `eager_input_streaming: true` normally turns off the buffering and validation of a user-defined tool's input, so that fragments stream as they are generated. Claude Opus 5.6 and Claude Sonnet 5.6 have an exception: when the tool also sets `strict: true`, it is still checked, and its input can arrive all at once at the end. The jump is therefore expected with this pairing on those two models, and the panel should handle both gradual fragments and one late delivery.